**Using a Claude subscription in GitHub Actions workflows**

Subscribers on a Pro, Max, Ultra, Team, or Enterprise plan can run the Claude Code GitHub Action without a Claude API key. On their own machine, they generate a long-lived OAuth token:

```bash
claude setup-token
```

They then add that token to the repository as a secret so that workflows can authenticate with the subscription. The name of that secret is `CLAUDE_CODE_OAUTH_TOKEN`.